Prompt caching on the Claude API reuses a prefix, meaning the opening part of a prompt. To benefit from it, place static content first and put whatever varies after it. Moving content around this way changes the prompt that the model reads, so check the reordered version on an eval, the set of test tasks that measures the quality of the application's results.